An operations analyst feeds lease overviews into a dashboard that expects the same headings every time and a visible marker where a detail is missing. Her pipeline summarizes lease chunks and then merges them, a technique called meta-summarization. The Python example in the Claude Cookbook guide "Summarization with Claude" (August 7, 2024) handles this in the final prompt sent to `claude-sonnet-5-5`. That prompt repeats the six sections used for the chunk summaries: parties involved, property details, term and rent, responsibilities, consent and notices, and special provisions. It asks for bullet points nested in an XML header per section and gives this format instruction:

```
Provide the summary in bullet points nested within the XML header for each section. For example:
<parties involved>
- Sublessor: [Name]
// Add more details as needed
</parties involved>
If any information is not explicitly stated in the document, note it as "Not specified".
```